Whether a given transcript comes from stable or beta coverage can be read off the product behind it. A Claude Enterprise session from Claude Code, Claude for Microsoft 365, or Cowork (on a user's machine or in the cloud) has stable coverage. One from the Claude Science desktop app, Claude in Chrome, Claude Tag, the new projects experience or a Google add-in has beta coverage. Compliance API responses label those beta products in `product_surface` as `claude_science`, `claude_in_chrome`, `claude_tag`, `claude_projects`, and `office_agents/google_sheets`, `office_agents/google_docs` or `office_agents/google_slides`.